Up to 24 hours since last use is how long the JSON schema is cached when a Claude API tool is marked `strict: true`. Nothing but the schema is cached: prompts and Claude's outputs are not stored. The feature concerned is strict tool use, whose zero data retention (ZDR) eligibility is listed as qualified, with restrictions on Covered Models.